**When a Claude Tag channel's model or reply mode traces back to the workspace level, the identifier I get there starts with `slws_` rather than being Slack's `T…` ID, correct?**

Correct. The Anthropic Terraform provider's `anthropic_beta_claude_tag_slack_channel` data source gives both `sources.model.slack_workspace` and `sources.reply_mode.slack_workspace` a single read-only string, `slack_workspace_id`, which is the workspace's identifier starting with `slws_`. Watch for a naming overlap in the same data source: the required `find_one_by.slack_workspace_id` argument takes Slack's identifier for the workspace, as in the channel object's `slack.workspace_id`, and not the workspace object's `id`. Slack's workspace identifiers start with `T`, such as `T0123ABCD`.